Web OAuth is the flow used for the initial install of a Zoom App, as described by the partner-built Zoom plugin in Anthropic's knowledge-work-plugins repository. It starts when the user clicks "Add" in the Marketplace. The browser then opens Zoom's OAuth page:

```
https://zoom.us/oauth/authorize?client_id=...&code_challenge=...
```

Once the user clicks "Allow", Zoom redirects to the app's redirect URI with `?code=...` attached. The app's backend server exchanges that code, together with the `code_verifier`, for an access token.